**"Progressive disclosure" in Agent Skills: what does it mean in practice?**

Progressive disclosure means that Claude loads a Skill's information in stages, as needed, rather than consuming context upfront. The filesystem-based architecture of Agent Skills makes it possible: a Skill is a directory of files, so its parts can be read separately. A Skill can contain three types of content, and each type loads at a different time. Level 1, the metadata (`name` and `description`), always loads at startup. Level 2, the instructions in the body of `SKILL.md`, loads when the Skill is triggered. Level 3, bundled resources and code, loads only as needed.